Reading, changing or removing one group in the Zoom SCIM2 API means choosing among three operations. Getting a group is GET, with operation ID `groupSCIM2Get`. Updating a group is PATCH, with operation ID `groupSCIM2Update`. Deleting a group is DELETE, with operation ID `groupSCIM2Delete`. In the endpoint inventory kept by the Zoom Plugin for Claude in Anthropic's knowledge-work-plugins repository, all three use the same path template:

```
/scim2/Groups/{groupId}
```